Campsites on a national park's booking site appear twice: once in an ordinary results list and once on a drawn map of the grounds. The developer of a trip-planning agent on `claude-opus-5-5` sees it point at named elements in the list but at pixel positions on the map, and asks whether the mix is a fault.

It is expected. With the browser use tool (`browser_toolset_20260801` in the Messages API), Claude has two targeting styles. One is an element reference returned by `read_page` or `find`; the other is a coordinate in viewport pixels. Claude Opus 5.5 switches between them according to what each page exposes.

```json
{ "type": "ref", "ref": "ref_4" }
{ "type": "coordinate", "x": 640, "y": 312 }
```

The developer has two ways to steer the choice: the wording of the prompt, and what the executor (the application code that runs the browser) returns.